# Self-test: Claude Code alias changes by version

Model aliases in Claude Code, such as `haiku` and `best`, were repointed in specific releases. Cover the answers and try each question.

**1. Which release first gave Anthropic API users Haiku 5.5 for `haiku`?**
Claude Code v2.1.293. The change applied to the Anthropic API. In versions before v2.1.154, `haiku` meant Haiku 4.5 on every provider.

**2. A developer on the Anthropic API ran `/model sonnet` in v2.1.197 and again in v2.1.284. What did each give?**
Sonnet 5 the first time and Sonnet 5.5 the second. Those were the two releases that introduced those versions for `sonnet` on the Anthropic API.

**3. True or false: `best` always followed `opus`.**
False. It started to match `opus` in v2.1.321. Earlier versions used whatever model `fable` resolved to, where Fable was available.

**4. List the versions that `fable` pointed to.**
Fable 5 on every provider before v2.1.154, Fable 5.1 from v2.1.257, and Fable 5.2 from v2.1.321. Claude apps gateway sessions were excluded from the two later changes.

**5. When did a Pro subscriber's `default` stop being Sonnet?**
In v2.1.280, when `default` changed to Opus 5.5 on subscription plans and the Anthropic API. Pro and Team Standard had used Sonnet until then.

**6. Which providers got Opus 5.5 for `opus` in that same release?**
Four of them: the Anthropic API, Claude Platform on AWS, Amazon Bedrock, and Google Cloud's Agent Platform.